The Binder Gauntlet guide lists a multiple-sequence alignment for the target, in a3m format, as a recommended input to Anthropic's de novo binder design skill. It says to build the alignment in advance using the structure predictor's own tools, because some predictors score the target side better when they have one. The alignment applies only to the target: the binder side is always a designed sequence and has no alignment.